**Zoom plugin upgrade checklist: the three file comparisons**

The upgrade checklist in the Zoom plugin, a partner-built Claude plugin in Anthropic's knowledge-work-plugins repository, covers the Zoom Meeting SDK React Native wrapper and begins with three comparisons between versions. Step 1 compares the API types in `src/native/ZoomSDK.ts`. Step 2 compares the option mapping in the Android file `RNZoomSDKModule.java`. Step 3 compares the auth, join and start implementations in the iOS file `RNZoomSDK.m`. Smoke tests and a review of setup requirements come after these comparisons.